**Vaults and environment variable credentials**

Vaults, which hold credentials for agents in Claude Managed Agents, can store environment variable credentials as of Anthropic's June 9, 2026 release. This lets agents use CLIs, SDKs, and other services that authenticate through environment variables. The change arrived in the same release that introduced scheduled deployments, the public beta feature that runs an agent on a cron schedule.